Why does the sample project call the product one thing while the documentation calls it another? A technical writer preparing an internal onboarding guide for a Zoom integration runs into this and worries she has mixed up her materials. The Zoom plugin's Virtual Agent 5-Minute Runbook, kept in the partner-built folder of Anthropic's GitHub repository anthropics/knowledge-work-plugins, anticipates the mismatch in its fifth and last step, the "Drift Check".

That step says to validate the naming in the docs against the naming in the samples. The docs use `Virtual Agent`. The samples use `Virtual Assistant` or `LiveSDK`. So when she finds `Virtual Assistant` or `LiveSDK` in sample code, she can recognize it as sample naming, compare it with the docs' `Virtual Agent`, and note both sets of names in her guide.